A genomics lab's repository holds a conda `environment.yml`, a Kubernetes `deployments/` folder and, as of today, one Claude Managed Agents agent and its environment. A researcher is about to sync from the root with a dot because it is shorter to type.

Naming the files is the safer way to call `ant apply`, the Anthropic CLI command (`ant` 2.18.0 or later) that creates or updates resources from files. A directory argument is walked to any depth, and anything resembling a resource gets applied. Conda's `environment.yml`, Kubernetes' `deployments/` and Claude Code plugins use the same names that `ant apply` treats as resources. A cloned repository can also contain look-alike files that its user has never read.

The researcher lists only what she wrote:

```sh
ant apply agents/summarizer.md environments/cloud.yaml
```

Passing `.` or a directory is for cases where the whole tree is really wanted.